**Capacity planning for Claude's Message Batches API on the Scale tier: what are the ceilings, and who do I ask if we outgrow them?**

Scale gives you 4,000 requests per minute, room for 500,000 batch requests in the processing queue, and 100,000 batch requests per batch. A batch request is one part of a Message Batch, so five full-size batches fill the queue. The limits are shared across all models.

To go beyond Scale, contact sales through the Rate limits page in the Claude Console (`platform.claude.com/spending/rate-limits`). The route differs on Claude Models on Google Cloud (Anthropic managed) and Claude Platform on AWS: there, use **Request higher limits** on that same page if you see it.